When a workspace doesn't permit the inference geography of a running Claude Managed Agents session with async tools (beta, header `managed-agents-2026-04-01`), a model request can fail. The remedy has an order: restore permission for the geography first, and send a message afterward. The failure arrives on the session's stream as `model_request_failed_error`, and you won't find the geography named in its message.